**Disk or network: where base64 PDF bytes come from**

A base64 PDF request to Claude needs the file's bytes, and Python can obtain them from either place. Reading from disk uses binary mode:

```python
import base64
import httpx2

with open("document.pdf", "rb") as f:
    pdf_data = base64.standard_b64encode(f.read()).decode("utf-8")
```

With no local copy, download the PDF at `pdf_url` and encode the response content:

```python
raw = httpx2.get(pdf_url, follow_redirects=True).content
pdf_data = base64.standard_b64encode(raw).decode("utf-8")
```

The encoding step is the same; only the byte supplier changes, from `f.read()` to `httpx2.get`.